**Q: I'm counting API calls in a test suite for our Claude agent. Which mutating methods on the message thread helper stay local?**

Three of them make no request. `thread.update(...)` changes fields for later turns. `thread.append(...)` (C#, Go: `thread.Append(...)`; PHP: `$thread->append(...)`) stages messages in the helper without sending them. `thread.fork()` copies the thread, and the copy contacts the API only on its first turn, when it sends the full conversation in a new create request. Your test should expect zero calls from any of these on their own. The helper belongs to message threads, the beta Claude API feature in which the server keeps the conversation and later turns send only new messages.